**`claude-sonnet-5-5` with the advisor tool**

`claude-sonnet-5-5`, as executor (the request's top-level `model`) in the Claude API's beta advisor tool, can consult these advisors through the tool's `model` field: `claude-mythos-5-2`, `claude-fable-5-2`, `claude-mythos-5-1`, `claude-fable-5-1`, `claude-mythos-5`, `claude-fable-5`, `claude-opus-5-6`, `claude-sonnet-5-6`, `claude-opus-5-5`, `claude-opus-5` or `claude-sonnet-5-5`. Claude Opus 4.8, 4.7 and 4.6, Claude Sonnet 5 and Sonnet 4.6 return a 400 as advisors. Each accepted advisor answers with the encrypted `advisor_redacted_result` content type, not plaintext.

```json
{
  "type": "advisor_20260301",
  "name": "advisor",
  "model": "claude-opus-5"
}
```